Amara runs batch document processing for a publishing house. Before a large job, she wants her Go scheduler to check what caps on traffic apply to the specific Anthropic workspace that the job runs in, and to stop relying on numbers pasted into a config file.

In the Anthropic Go SDK, a workspace's rate limits are read with `client.Organization.Workspaces.RateLimits.List`. The arguments are a context, the workspace ID as a string, and an `anthropic.OrganizationWorkspaceRateLimitListParams` query. It calls GET /v1/organizations/workspaces/{workspace_id}/rate_limits and returns `(*pagination.PageCursor[anthropic.WorkspaceRateLimit], error)`. The page type is `pagination.PageCursor`, which differs from the `pagination.Page` type that `client.Organization.Workspaces.List` returns.

```go
limits, err := client.Organization.Workspaces.RateLimits.List(
	ctx,
	workspaceID,
	anthropic.OrganizationWorkspaceRateLimitListParams{},
)
if err != nil {
	return err
}
```